**Steps to take over Claude's cloud browser so I can sign in to a site myself?**

The cloud browser runs on Anthropic's servers and is in beta on Pro, Max, and Ultra plans. There are four steps:

1. Find the browser's card in your chat or task and open the browser from it.
2. Select "Take control."
3. Do what you came to do, such as signing in. Claude can't use the browser during this step, but it can see what you enter.
4. Select "Hand back to Claude." On iPhone and Android the button reads "Hand back."

If you hand it back while signed in, Claude stays signed in to that site in that chat or task and can act as you.